An empty `thinking` field in a response's `thinking` block is expected on Claude Mythos Preview and on Claude 4.7 and later models, such as Claude Opus 5.6. It reflects the default `display: "omitted"` in the Messages API `thinking` parameter. Such a block still has to go back to the API, even with no text in that field. On Claude 4.6 and earlier models the field holds a summary when `display` is unset, because their default is `"summarized"`.